Priya runs developer tooling at a logistics firm, and she keeps a hand-edited spreadsheet of who changed the team's Claude Code configuration profiles and when. It is always a week out of date. The compliance activities feed in the Claude API can replace it. `GET /v1/compliance/activities` lists activities for the authenticated tenant, and the type `org_claude_code_managed_settings_profile_updated` (object `OrgClaudeCodeManagedSettingsProfileUpdated`) appears whenever a Claude Code managed-settings profile is renamed or its settings document is replaced.

```
GET /v1/compliance/activities?activity_types[]=org_claude_code_managed_settings_profile_updated
```

One limit matters for her plan: the record points to the profile only by identifier and version. The settings document itself is not in the activity, so the feed tells Priya that a profile changed and which versions were involved, but it does not show her the settings text.